**`raise ValueError("...")` in an MCP tool**

`ValueError` is an ordinary Python exception, and raising it from a tool in version 2 of the MCP (Model Context Protocol) Python SDK reports the failure only halfway. The result's `isError` field, which is true when a tool failed, does get set to true. The error message in the parentheses is not sent, so Claude has to guess what went wrong. `ToolError` is the exception that delivers the message as well.

```python
raise ValueError("...")   # isError true, message not sent
raise ToolError("...")    # isError true, message sent
```